A sales operations lead at a software firm was drawing up her list of tools for the autumn and wanted to know whether her team could yet work with their customer records inside the AI assistant they already used. She also needed a date and a release stage to put in her planning document.

The Claude changelog answers both. Its entry dated September 15, 2026 is titled "Salesforce in Claude is now available in beta" and carries a Beta label. Anthropic filed the entry under the product Claude, the feature Plugins, and the department Sales. For her document, the accurate line is that Salesforce in Claude, a plugin built with Salesforce, became available as a beta on September 15, 2026.